A three-person team is building a trail-mapping app. Tomás writes the iPhone version, Wen writes the Kotlin code, and Dara runs the GraphQL backend. All three use Claude Code, and Dara asks whether one plugin could serve everyone or whether each person must hunt for a separate one.

Apollo Skills, a plugin in the Claude marketplace that supplies Apollo GraphQL agent skills for Claude Code, spans all three jobs. Its listing names nine Apollo technologies:

- Apollo Client
- Apollo Server
- Apollo Federation
- Apollo Connectors
- Apollo Router
- the Rover CLI
- Apollo iOS
- Apollo Kotlin
- the Apollo MCP server

Tomás's work lines up with Apollo iOS and Wen's with Apollo Kotlin. Dara can compare her backend tools with the remaining entries, such as Apollo Server, Federation and Router. The listing is at claude.com/marketplace/plugins/apollo-skills.